# Fill in the blanks: a raw schema in the Claude C# SDK

The listing asks Claude Opus 5.6 for structured outputs, a response shaped by a JSON schema that the request carries. Three pieces are missing.

```csharp
var client = new AnthropicClient();

var response = await client.Messages.Create(new MessageCreateParams
{
    Model = Model.ClaudeOpus5_6,
    MaxTokens = 1024,
    Messages = [new UserMessageParam { Content = "Job ad: remote Rust engineer wanted." }],
    OutputConfig = new OutputConfig
    {
        Format = new JsonOutputFormat
        {
            Schema = new /* A */
            {
                ["type"] = JsonSerializer.SerializeToElement("object"),
                ["properties"] = JsonSerializer.SerializeToElement(new
                {
                    role = new { type = "string" },
                    remote = new { type = "boolean" },
                }),
                ["required"] = /* B */,
                ["additionalProperties"] = JsonSerializer.SerializeToElement(false),
            },
        },
    },
});

if (response.Content.Select(block => block.Value)./* C */.FirstOrDefault() is { } textBlock)
{
    var job = JsonSerializer.Deserialize<JsonElement>(textBlock.Text);
    Console.WriteLine(job);
}
```

**A: `Dictionary<string, JsonElement>`.** This is the C# container for a raw schema. The Go SDK uses `map[string]any` for the same job, the Java SDK builds a `JsonOutputFormat.Schema` through `putAdditionalProperty()` calls, and the TypeScript SDK takes an object literal. A flat schema in any of them sets `type`, `properties`, `required` and `additionalProperties`, the last one to `false`.

**B: `JsonSerializer.SerializeToElement(new[] { "role", "remote" })`.** All four entries are converted by that `System.Text.Json` method. Only the input varies: a string for the type, an anonymous object for the properties, a string array for the required names, and a boolean for `additionalProperties`.

**C: `OfType<TextBlock>()`.** Claude's JSON arrives in a text content block. `.Select(block => block.Value)` unwraps each block, the type filter keeps the text blocks, and `FirstOrDefault()` takes the first. Its `Text` then becomes a `JsonElement` through `JsonSerializer.Deserialize<JsonElement>`.